**One of our customers registered through Sign in with Claude months ago and now says it doesn't let her in. I assumed that once it worked for someone, it would keep working?**

That assumption doesn't hold. Some people in Claude Enterprise organizations can't sign in with Claude, even if they signed up that way earlier, so a successful registration is no guarantee of later access. A user who deletes their Claude account also loses this way in, and Anthropic doesn't notify your app. When you build on Sign in with Claude, which is a beta service, give every account another way to log in, including accounts that were first created through Claude.